To obtain an access token for a system, an agent can show that system's authorization server a short-lived credential that belongs to that agent alone. The credential comes from the agent's platform, for example Claude Managed Agents or Claude Tag, and the server returns the token after checking that a trusted platform was the origin. This flow is how Workload Authorization Grant (WAG) operates. WAG is an open, OAuth-based standard for which Anthropic introduced support on December 8, 2026.